A freight company's quoting tool already monitors each step of a quote: rate lookup, route check and a summary written by Claude. The engineer wants the Claude portion to appear as part of the summary step, and he is considering passing IDs around manually to stitch the records together.

With OpenTelemetry, the link comes from where the call is made. A span records one operation, and spans can contain other spans. To connect Claude API spans to your own traces, call the Anthropic SDK from inside one of your own spans. Three levels result: your span contains the SDK span, and the SDK span contains the API span. In Python, with a tracer provider registered beforehand, it looks like this:

```python
from anthropic import Anthropic
from opentelemetry import trace

client = Anthropic()
tracer = trace.get_tracer("my-service")

with tracer.start_as_current_span("write_quote_summary"):
    message = client.messages.create(
        model="claude-opus-5-6",
        max_tokens=1024,
        messages=[{"role": "user", "content": "Summarize this freight quote"}],
    )
```